A design engineer at a pump maker has scored three housing materials against cost, mass and manufacturability. The design review is in an hour, one material leads comfortably, and she wants to skip testing whether the result survives different priorities.

The trade-study-report skill in the Claude for Manufacturing plugin, published in the GitHub repository anthropics/claude-plugins-official, does not allow that shortcut. A trade study ranks options by weighted scores, and a sensitivity analysis varies those weights to see whether the ranking holds. The skill tells Claude to run the sensitivity analysis on every trade study: "This runs every time. It is never optional." That applies however confident the ranking looks and however little time is left before the review. Her comfortable lead and her deadline are the two conditions that the skill names as making no difference.